**Giving an agent a skill stored in the same repository**

With a skill at `skills/pr-summary/SKILL.md` and a Claude Managed Agents agent at `agents/summarizer.md`, no ID lookup is needed to join them. Point the agent at the skill's folder, counting from the agent file's own location, and the Anthropic CLI's `ant apply` (2.18.0 or later) supplies the ID:

```yaml
skills: [../skills/pr-summary]
```

Writing an ID is the approach reserved for a resource with no managing file in the repo, for example `agent_01...` or `env_01...`. A value that is neither a path reference nor such an ID is passed along exactly as typed.